Switching a destination from a short list of workspaces to the whole organization is an edit that an admin can make in the Claude Console after setup. You picked the coverage while adding the destination (the observability endpoint that receives Claude API spans), and the choice stays editable. Click the destination with the **Workspace** filter on **All**, adjust **Workspaces**, and confirm with **Save**. All of this happens on the OpenTelemetry settings page at `https://platform.claude.com/settings/opentelemetry`.